On the whiteboard for a ski-resort operations assistant, the architect has sketched a background worker whose only job is to count tokens and ask Claude for a recap whenever a shift-long chat gets big. That worker can be erased.

Threshold compaction, in beta on the Claude Messages API, puts the token threshold on the same ordinary requests that carry the chat. When input tokens reach it, the API writes the summary partway through that request and then carries on with the answer, so no separate summarization call exists to schedule. In the Python SDK:

```python
response = client.beta.messages.create(
    betas=["compact-2026-01-12"],
    model="claude-opus-5-6",
    max_tokens=16000,
    messages=messages,
    context_management={
        "edits": [
            {
                "type": "compact_20260112",
                "trigger": {"type": "input_tokens", "value": 150000},
            }
        ]
    },
)
```

The `trigger` value must be at least 50,000 tokens.